No-shows by meeting invitees are handled in Claude by a group of three tools, one each for create, get and delete. Their exact names are `meetings-create_invitee_no_show`, `meetings-get_invitee_no_show` and `meetings-delete_invitee_no_show`. The group is part of the tool list for Calendly, the Claude marketplace plugin described as "Manage scheduling and access meeting recaps."